Customizing a plugin for a company calls for context about that organization, such as which tools it uses and how its teams name their channels. Query patterns for collecting that context appear in Anthropic's knowledge-work-plugins GitHub repository under the heading "Knowledge MCP Search Strategies". That document is the file `search-strategies.md`, kept among the references of the cowork-plugin-customizer skill in the cowork-plugin-management plugin.